**When I use Sync from GitHub for a Claude design system, it pulls in all our components automatically, right?**

No, components are up to you. During Sync from GitHub, which fills in a design system from code in a repository, Claude lists the components it found and asks which ones to include. Bringing them in means Claude has to run your project's build, so it asks for your permission before doing that. Colors, type styles, spacing, corner radii, fonts, logos and docs are the items that get imported. Included components are what let designs and prototypes use your team's real ones. Design systems are in beta on Pro, Max, Ultra, Team and Enterprise plans and unavailable on Free.